Customers of a bicycle retailer shifted toward cheaper models this season. The owner's bookkeeper has been asked to show that shift as its own line, apart from how many bikes sold and what prices were charged.

The variance-analysis skill in Anthropic's finance plugin (repository anthropics/knowledge-work-plugins) gives a three-way decomposition for separating mix, meaning the proportions in which products sold:

```
Volume Effect = (Actual Volume - Budget Volume) x Budget Price x Budget Mix
Price Effect  = (Actual Price - Budget Price) x Budget Volume x Actual Mix
Mix Effect    = Budget Price x Budget Volume x (Actual Mix - Budget Mix)
```

The volume effect holds price and mix at budget. The price effect uses budget volume with actual mix. The mix effect holds price and volume at budget and measures only the change in mix. The bookkeeper's analysis should go to a qualified financial professional before it is used in reporting, as the skill asks.